Every web search shows up twice in Tomasz's activity feed for a travel-planning agent team: once under the lead agent's name and once under the helper that actually ran it. He has been removing repeats by comparing text, which also hides legitimate repeated searches.

The event itself identifies the duplicate. In Claude Managed Agents (beta header `managed-agents-2026-04-01`), a child thread's tool calls can be cross-posted to the session-level stream, which is the coordinator's primary thread. A cross-posted `agent.tool_use` event carries `session_thread_id`. When your code also watches each child's own thread stream, that watcher already shows the call, so the session loop should print only the calls that lack the field. In Python:

```python
with client.beta.sessions.events.stream(
    session.id, betas=["managed-agents-2026-04-01"]
) as stream:
    for ev in stream:
        if ev.type == "agent.tool_use" and not ev.session_thread_id:
            print(f"[coordinator used {ev.name}]")
        elif ev.type in ("session.status_idle", "session.status_terminated"):
            break
```